**What to ask for when the statement and the books disagree**

Fatima runs the office of a dental practice. January's bank statement doesn't agree with the books, and she has drafted a long message telling Claude, step by step, how to compare each line.

In Cowork, a workspace in Claude, most of that draft is unnecessary. For a bank reconciliation, Claude reads the bank statements and the chart of accounts (the list of accounts in her books) from a folder, then cross-references every transaction against the source documents. The matching is Claude's job.

Fatima's prompt should concentrate on what she wants back: a reconciliation report, correcting journal entries, or both. For example: "Reconcile my January bank statement against my chart of accounts. Match the transactions to the right accounts, flag anything that doesn't line up, and write journal entries to fix any discrepancies."